**Synced skills moved to `.trash/`**

When skills that Claude Code downloaded from claude.ai stop loading and turn up in a `.trash/` folder, the files are still recoverable there, but only until Claude Code deletes them. This move is what follows when an organization ends skill syncing for all of its users at once. The organization does that on claude.ai by turning off the setting named **Plugins and skills**.